An agent is told what a memory store holds through its system prompt: once the store is attached, a free-text summary of at most 1,024 characters is included there. Because the agent receives it, that summary should be written with the agent's use in mind. The Anthropic Terraform provider's `anthropic_beta_memory_stores` data source returns it as `description` on each item, with an empty string for stores that have none.

```hcl
data "anthropic_beta_memory_stores" "stores" {}

output "first_description" {
  value = data.anthropic_beta_memory_stores.stores.items[0].description
}
```